**What's in `agent_toolset_20260401`?**

That identifier names a toolset for Claude Managed Agents, Anthropic's hosted runtime for tool-using agents. It provides eight tools:

- `bash`
- `read`
- `write`
- `edit`
- `glob`
- `grep`
- `web_fetch`
- `web_search`

You give it to an agent as an entry with `"type": "agent_toolset_20260401"` in the `tools` list of `client.beta.agents.create` in the Python SDK. An agent doesn't have to keep all eight switched on. The Claude Cookbook data analyst agent, for example, disables `web_fetch` and `web_search` because its analysis is offline, which leaves the other six enabled.